**I pushed our MDM profile to Windows and the Claude Desktop config window is locked. Does that prove it worked?**

Only partly. When you deliver Claude Desktop on 3P (third-party provider) settings through MDM, you should confirm that the in-app configuration window opens read-only. On Windows, though, a misspelled value locks the window as well, so a locked window doesn't show that your values are correct.

Generate a diagnostic report from Help > Troubleshooting > Generate Diagnostic Report. Open `managed-config.txt` in the report, and compare each value there with the value you set in the profile.